**Q: Our web app uses the Zoom Video SDK, and too many sessions fail right at the start. Is there some way to catch a bad device or connection before people try to join?**

The `video-sdk/web` skill in the Zoom plugin for Claude recommends a pre-join readiness gate built on the Zoom Probe SDK, which runs browser, device and network diagnostics. The gate is optional, and the skill recommends it for reliability when you need to reduce failed starts. It sits before the `client.join(...)` call and has three steps:

1. Run the diagnostics with the Probe SDK.
2. Evaluate the policy, which is one of `allow`, `warn` or `block`.
3. Start the Video SDK join only when the policy allows.